**Q: I run a small shop and I'm new to all this. One of my tools only seems to have a username and password. I assume Claude's build-connector skill just finds some way around that and hooks it up anyway?**

No. The build-connector skill, part of Anthropic's Small Business plugin, tells Claude to use tokens and OAuth only. If a system offers nothing but password authentication, Claude is to say so and let you decide with that knowledge rather than work around it. Where tokens exist, the skill's model response has you create one and enter it in the connector settings, away from the chat:

```
This needs a read-only API token, not your login. Create one under
Settings → API, then add it through the connector settings — don't paste it
here.
```